"227 passed, 1 failed (test_login)" follows the package name in every completed test run of Anthropic's example loop for async tools on the Claude Messages API, because the summary is fixed. It arrives after a 10-second sleep, with no progress updates along the way. In Python, the pause is a wait on the `threading.Event` named `stop`, and setting the event ends the run with an error:

```python
if stop.wait(timeout=10):
    raise RuntimeError("The test run was stopped.")
```

The tool behind this output is the stand-in `run_tests`.